**Q: What is an AI pilot supposed to accomplish in Anthropic's adoption approach for life sciences?**

A pilot has two jobs: to show value quickly and to build real expertise at the same time. "Launch a pilot" is the second of three steps in Anthropic's Enterprise AI Transformation Guide for Life Sciences, and the guide specifies that teams run carefully chosen pilots. This step comes after "Lay the foundation," in which an organization establishes strategy, stakeholder alignment, and governance. It comes before "Scale impact," in which the pilots that succeed are expanded across the business through structured rollout programs and centers of excellence.